An issue arrives for the maintainer of a small Claude API client used by game-modding tools: "Your validator rejects my option, and sometimes the model's reasoning vanishes with no error."

Both complaints concern preserved thinking. The API checks that the history before a replayed `thinking` block is unchanged, and an edit can produce a 400. Callers may instead have the block dropped by sending the `thinking-binding-controls-2026-08-01` beta and this inside `thinking`:

```json
"block_binding": {"prefix_mismatch_behavior": "drop_block"}
```

An options schema that rejects unknown keys stops callers from choosing `"drop_block"`, so the maintainer should forward `thinking.block_binding` unchanged. The vanishing reasoning comes from a handler that catches the 400, strips thinking and retries on the caller's behalf. The library should not hide that error: if it keeps the automatic retry, it logs that it did so.